**Shutting a partner's API off completely**

A car rental company has ended a contract with a mapping partner. Claude was permitted to read certain paths on the partner's servers, and the developer now wants every request to those servers refused, whatever the method, port or path.

The permission is an allow entry, one kind of domain entry in a Claude Tag Bundle. The Claude Tag API (beta, Claude Enterprise organizations only) can turn it into a block entry for every request to its hosts. In the Python SDK:

```python
import anthropic

client = anthropic.Anthropic()
domain = client.beta.organization.claude_tag.bundles.domains.update(
    "apr_01Tk7mWb4XcQ9dF2yLs8Vn3e",
    bundle_id="capp_011CZkZjLP1cWxj5EtMmdgbq",
    match={"ports": None, "methods": None, "path_patterns": None},
    action={"type": "block"},
)
print(domain.action.type)
```

The printed value shows the new action. All three `match` fields are required when the action switches. The block covers only requests through Agent Proxy. In Anthropic-hosted environments, the environment's network access setting controls Claude's fetch tool and plain HTTP requests.